**Worked example: reviewing a counterparty's contract with Claude's legal tools**

Suppose an in-house lawyer receives a draft agreement from a counterparty and must send back a revised version. Anthropic's Claude for legal teams page describes tools that fit each stage of that job.

**Checking the draft.** The lawyer uses the legal artifact (a ready-made, editable template) for checking contracts against a playbook. She attaches her team's playbook of positions along with the draft. Every clause comes back marked standard, fallback, deviation, or missing, with its quoted wording set next to her team's position. Whatever needs sign-off is sent to the right approver.

**Marking up the document.** For the edits she turns to Claude for Microsoft 365, which works inside Word. Anthropic says Claude handles full redlining with tracked changes, document comparison, and MSA-scale review there (an MSA is a master services agreement), all without leaving the document.

**Preparing the next turn.** Claude for Microsoft 365 pulls in prior versions and Outlook context, and it can pull in pleadings as well. It drafts the next turn of the document for the lawyer's review and tracks every change for the audit trail.

**Tuning for the organization.** Her team can also add legal plugins, which combine tools, skills, and integrations. Anthropic offers practice-area plugins for contract review, NDA (non-disclosure agreement) triage, compliance workflows, and more. All of them are configurable to the organization's playbook and risk tolerances.